**I think in terms of teams, so clicking through each connector feels backwards. Can I set how our custom "Design" role signs in to Claude connectors from the role itself?**

You can. With Enterprise-managed auth on Team and Enterprise plans, open Organization settings > Roles, pick the custom role, and go to its Connectors tab. The setting called "How members connect" governs how that role's members authenticate, either across every connector at once or per connector. It has three options:

- **Individually:** members sign in with their own accounts.
- **Managed authorization:** members connect through the identity source set for each connector, which is either IdP-managed or Claude-issued (beta).
- **Set per connector:** you make the choice separately for each connector.